A finished tool call from the Claude Messages API always has an object in `tool_use.input`, yet the same input looks different while streaming. It comes as string pieces of incomplete JSON, such as `{"location": "San Fra`, cut off in the middle of a value. Sending strings lets the stream be as granular as possible. Each piece sits in the `partial_json` field of a delta whose type is `input_json_delta`, delivered in a `content_block_delta` event for the `tool_use` block.